# Reference Card: Claude Opus Versions and Thinking in the Java SDK

Thinking is reasoning that Claude produces ahead of its answer. A Java call to the Claude API configures it through `.thinking(...)` on `MessageCreateParams.Builder`. Effort is a separate setting, passed inside an `OutputConfig`. Each row below lists what one group of models does with the same choices.

| Model | `.thinking(...)` left out | `ThinkingConfigDisabled` | Effort when unset | Fixed `budgetTokens` |
|---|---|---|---|---|
| Claude Opus 4.7, Opus 4.8 | No thinking | – | – | 400 |
| Claude Opus 5 | Adaptive thinking runs | Accepted at `HIGH` or lower; 400 at `XHIGH` or `MAX` | `high` | 400 |
| Claude Opus 5.5, Opus 5.6, Sonnet 5.6 | Thinking runs; it is always on | 400 at every effort | `medium` | 400 |

A dash marks a combination that this card does not cover.

**Reading the first column.** An absent `.thinking(...)` call is not a portable way to request a plain answer. It means "no thinking" on Opus 4.7 and 4.8, while on Opus 5 it means adaptive thinking, where Claude decides when and how much to think.

**Reading the effort column.** Moving from Opus 5 to Opus 5.5, Opus 5.6 or Sonnet 5.6 lowers the unstated effort by one step. Setting `OutputConfig.Effort.HIGH` explicitly keeps it at high.

**Reading the budget column.** `ThinkingConfigEnabled.builder().budgetTokens(N)` sets a fixed token allowance for thinking. It is removed on Opus 4.7 and later, on Sonnet 5 and later, and on Fable / Mythos 5, 5.1 and 5.2. Opus 4.6 and Sonnet 4.6 mark it as deprecated. Models older than 4.6 still turn thinking on with it.